# Worked example: thirty compactions and then a wrap-up

An agent on `claude-opus-5-6` is porting a large test suite through the Claude Messages API, making tool call after tool call. Total token consumption on such a job can grow significantly, and the team wants it to finish gracefully at around 3,000,000 tokens.

Threshold compaction (beta, `compact-2026-01-12`) summarizes older context once input tokens reach a trigger. With `pause_after_compaction` on, the API stops after the summary and returns the `compaction` stop reason, so the client can count each occurrence. In the Python SDK, the trigger and the pause share one edit:

```python
TRIGGER_THRESHOLD = 100_000
TOTAL_TOKEN_BUDGET = 3_000_000
n_compactions = 0  # set once, before the agent loop

response = client.beta.messages.create(
    betas=["compact-2026-01-12"],
    model="claude-opus-5-6",
    max_tokens=16000,
    messages=messages,
    context_management={"edits": [{
        "type": "compact_20260112",
        "trigger": {"type": "input_tokens", "value": TRIGGER_THRESHOLD},
        "pause_after_compaction": True,
    }]},
)

if response.stop_reason == "compaction":
    n_compactions += 1
    messages.append({"role": "assistant", "content": response.content})
    if n_compactions * TRIGGER_THRESHOLD >= TOTAL_TOKEN_BUDGET:
        messages.append({
            "role": "user",
            "content": "Please wrap up your current work and summarize the final state.",
        })
```

| `n_compactions` | Estimated usage | Action |
| --- | --- | --- |
| 1 | 100,000 | Continue |
| 29 | 2,900,000 | Continue |
| 30 | 3,000,000 | Append the wrap-up message |

The comparison is `>=`, so pause number 30 is the one that ends the work. The product is an estimate of cumulative usage, not an exact count.

By then the conversation has been compacted many times. The newest `compaction` block reflects the final state of the prompt, and its summary stands in for the content ahead of it.

One gap remains: when safeguards block a summary, the stop reason is `refusal`, which this check misses. Looking for the `compaction` block itself catches every pause.